**How do I unlock a hidden tool later in a Claude conversation, just by name?**

*I want a forecast tool to show up only once the user reaches a certain step.*

The Claude API's mid-conversation tool changes beta does this with a `tool_addition` block. On a supported model such as Claude Haiku 5.5, send `inline-tools-2026-09-15` or `mid-conversation-tool-changes-2026-07-01` (Bedrock Mantle and Vertex have only the second). A tool added by reference must already be in `tools[]`, marked `"defer_loading": True` if it starts hidden. In Python:

```python
tools = [
    {"name": "get_forecast", "description": "Get 5-day forecast",
     "input_schema": {"type": "object", "properties": {"city": {"type": "string"}}},
     "defer_loading": True},
]
```

At the right step, append this to `messages[]`:

```python
{"role": "system", "content": [
    {"type": "tool_addition", "tool": {"type": "tool_reference", "name": "get_forecast"}},
]}
```